An operations director notices that staff approved connector actions for their timed Claude prompts months ago and have forgotten about them. She currently sends a quarterly email asking everyone to review what they allowed, and she would prefer approvals that expire.

For scheduled tasks in Claude Desktop on third-party (3P), the configuration key `mcpScheduledTaskApprovalLifetimeDays` sets how many days a task's approvals of connector tools and file deletion last. Under that limit, a connector prompt offers, for example, **Allow for 7 days**, and the file deletion prompt in the Claude tab uses her number of days in place of **Allow for 30 days**.

Some approvals aren't covered. A lasting approval for a shell command, file path, or website has no time limit. In 20.12914.0 or later, most Microsoft 365 write tools don't make a Code tab run wait in **Auto** or bypass permissions mode, even with the key set.